The 400 "used in position expecting type X" failure in TRES Finance's GraphQL API is avoided by declaring each variable with the exact type the schema reports through `introspect`, not a remembered one. Typical values to sanity-check are `ReportOutputFormat` for `outputFormat`, `String` for `currency`, `DateTime` for `timestamp_*` and `[String]` for list filters. The format itself is never invented: `exportType` from `availableReportTypes` is copied verbatim into `exportFormat`. That guidance for new reports comes from tres-report-create, a skill in the TRES Finance plugin for Claude Code.